**What's a reliable way to prove Claude Desktop on 3P can reach Google Cloud before I roll it out? We're using Workforce Identity.**

Send a real message. This check works for every credential kind with Google Cloud's Agent Platform (formerly Vertex AI):

1. Click **Apply Changes** in the in-app configuration window.
2. Click **Save & Restart**, or **Relaunch now** when the changes were already saved.
3. After the relaunch, click **Sign in with Google Cloud** and finish signing in. This step applies when **Credential kind** is **Workforce Identity**, as in your case, or **Interactive sign-in**.
4. Send a message.

If Claude replies, the connection is confirmed. Don't rely on **Test connection** here, since it sends no test request to Google Cloud for Workforce Identity.